**Q: Which PagerDuty call tells me who is on call right now? My script also crashed on a result with no schedule.**

Use `GET /oncalls`, which returns current on-call assignments. As the pagerduty-api skill in Anthropic's claude-tag-plugins repository documents it, you can filter by `user_ids[]`, `escalation_policy_ids[]`, `schedule_ids[]` and `since`/`until`. The `earliest` parameter returns only the next on-call per escalation policy.

Each result has `user`, `schedule`, `escalation_policy`, `escalation_level`, `start` and `end`. The `schedule` field may be null for direct user targets, meaning an escalation rule that points at a person instead of a schedule. Your script should check for a null `schedule` before reading fields from it.